Anthropic's mcp-builder skill tells Claude what to do when a project already uses v1 of the MCP (Model Context Protocol) TypeScript SDK, `@modelcontextprotocol/sdk`. Claude tells the user once, in a sentence or two, that v2 (`@modelcontextprotocol/server`) is the current stable release, that v1 receives only bug and security fixes, and that this command migrates the project:

```
npx @modelcontextprotocol/codemod@latest v1-to-v2 .
```

After that, Claude continues with v1 unless the user asks to migrate.